Up to 200 epochs, early stopping and a batch size of 128 are the training settings for CITE-seq data in `citeseq_totalvi.md`, a reference in the scvi-tools skill of Anthropic's Bio-Research plugin. A plot of `model.history['elbo_train']` serves as the training check. The model has `n_latent` set to 20 and a `"normal"` latent distribution, with `"ln"` (labeled log-normal in that file) as the other choice, and is an instance of `scvi.model.TOTALVI`.

```python
model = scvi.model.TOTALVI(adata, n_latent=20, latent_distribution="normal")
model.train(max_epochs=200, early_stopping=True, batch_size=128)
model.history['elbo_train'].plot()
```